PR Steward, the agent that works on open GitHub pull requests, acts as the Claude GitHub App. GitHub can enforce reviews on what it pushes from an Anthropic-hosted environment when a team does two things: require reviews with branch rules, and keep the Claude GitHub App off each ruleset's bypass list. With a classic branch protection rule, the list to keep the app off is **Allow specified actors to bypass required pull requests**.